The actvox-document skill belongs to the ActVox plugin for Claude and is used when a user wants a document saved as a page in an ActVox workspace. The document types it names are a brief, memo, report, plan, PRD (product requirements document), meeting summary or research document. It researches, structures the content and writes the page through the actvox MCP (Model Context Protocol) server.